A session of the claude-quickstarts webhook-demo agent stalls if the agent uses a server-default toolset. Such a toolset includes tools that the runner in the self-hosted sandbox does not own, so the session is left waiting on them. The agent must therefore be given the toolset that the SDK runners and `ant beta:worker run` serve from inside the sandbox. That toolset is `agent_toolset_20260401`, a required entry in the `tools` list of `agents/webhook-demo.md`:

```yaml
tools:
  - type: agent_toolset_20260401
```